# Design note: a "Try again" button on top of the SDK message thread helper

**Context.** Our Ruby writing assistant calls the Claude API through the SDK thread helper for message threads (beta), a feature that holds the conversation on the server between turns. The interface needs one button for turns that did not finish. What the button must do depends on what the helper kept.

**Paused response.** For `stop_reason: "pause_turn"`, the button calls `send_message()` with no messages, and the helper resumes the response. The same method is `send()` in Python and `Send()` in Go and C#.

**Interrupted stream.** When a stream ends partway through a response, the helper retains the finished blocks and whatever text arrived. It never retries without being asked. The user has two paths. Typing a new message moves on, and that turn goes out as a create request with the full conversation. Pressing the button makes the same empty `send_message()` call, which resends the interrupted turn.

**Refusal.** Here the button becomes "Edit message". The helper hands us the `stop_reason: "refusal"` response but discards the turn and takes back the messages we passed to that call. The next turn opens a new thread from the conversation as it stood before the refused turn, so we send the user's rephrased text. This also applies when our code stops reading a stream after it has shown `stop_reason: "refusal"`, because the helper counts that turn as refused.

**Staged reference notes.** We add notes with `thread.append(...)`, which stages messages without sending them. Staged messages, including any given when the helper was created, survive a refusal and are included in the next create request. If a note caused the refusal, rephrasing the user's text leaves the note in place. In that case we start a new thread from `thread.params` with the note removed.